# Glossary of Managed Agents SDK resources

Claude Managed Agents is a beta feature of the Claude API, and each of its SDK resources lives under the `beta` namespace. Paths below use the Python spelling and follow `client.beta.`.

**Agent** (`agents`). An agent is made with `create`, read with `retrieve` or `list`, changed with `update` and retired with `archive`.

**Agent version** (`agents.versions`). The versions of an agent are read with `agents.versions.list`, the only method on this resource.

**Environment** (`environments`) and **Environment Work** (`environments.work`). Environment Work serves self-hosted environments. It sits beneath environments and exposes `poller`, `stats` and `stop`.

**Session** (`sessions`). Three resources hang from it: session events (`sessions.events`), session threads (`sessions.threads`) and session resources (`sessions.resources`).

**Deployment** (`deployments`). Besides `create`, `update` and `archive`, a deployment has three lifecycle methods found on no other resource: `pause`, `unpause` and `run`.

**Deployment run** (`deployment_runs`). This is a separate top-level resource with `list` and `retrieve`.

**Vault** (`vaults`) and **credential** (`vaults.credentials`). Credentials are nested in vaults. The method `mcp_oauth_validate` is defined on credentials, which makes its full path `client.beta.vaults.credentials.mcp_oauth_validate`; the vault resource has no such method.

**Memory store** (`memory_stores`), **memory** (`memory_stores.memories`) and **memory version** (`memory_stores.memory_versions`). Memories and memory versions are both nested directly under memory stores.

The glossary covers fifteen resources in total: agents, agent versions, environments, environment work, sessions, session events, session threads, session resources, deployments, deployment runs, vaults, credentials, memory stores, memories and memory versions.